Premium users of a TypeScript stand-up comedy writing app get four backup models, while free users get two. A customer downgrades mid-conversation, and the next request raises an error.

The app uses `betaRefusalFallbackMiddleware()`, the Claude SDK's beta client-side fallback middleware, and keeps a `BetaFallbackState` per conversation so that later turns start at the entry that took over. The state's `index` is a position in the fallback list. This conversation had moved to the fourth premium entry, and the free list has only two entries. A state used with a shorter list raises an error.

When the list shrinks, give the conversation a fresh `new BetaFallbackState()` through the `fallbackState` request option. The same caution applies to an `index` saved in a database: restore it only alongside the list that it was recorded for.